`client_tool_results` is an attribute of `web_fetch.url_sources` in `anthropic_beta_agent`, the Anthropic Terraform provider's resource for a Claude Managed Agents agent. It sets which custom tools' results contribute URLs that the web_fetch tool may fetch. The choices are "all" (the default), "none", an `only` list or an `except` list. Every name in such a list must be a custom tool in the same `tools` array. In this example, `my_tool` stands for a custom tool declared in that array:

```terraform
url_sources = {
  client_tool_results = {
    only = { tools = [{ name = "my_tool" }] }
  }
}
```